Before her marketing team adds anything to Claude, Tomoko likes to write down what it contains and where it connects. A colleague has asked to add a guide to LinkedIn Sales Navigator, and Tomoko needs those details for her notes.

The plugin is Sales Navigator Guide by Khalid Saidi, and its Claude marketplace listing shows two items under "What’s included." The first is Guide for Sales Navigator, which connects to skills.khalidsaidi.com. The second is linkedin-sales-navigator, whose description tells Claude to explain Sales Navigator from the author's paraphrased notes on its public help articles, dated 2026-11-05, and to help with prospecting plans, shared results and outreach drafts.

Tomoko's entry therefore records two components and one named connection, skills.khalidsaidi.com. She also notes that the plugin is independent and not affiliated with LinkedIn. The listing sits at claude.com/marketplace/plugins/guide-for-sales-navigator.